Because its render machines already sit in the office, an animation shop hosts the sandbox for its asset-upload agent itself. The upload tool reads an API key from an environment variable, and the developer would like the agent to use that key without seeing it.

Claude Managed Agents vaults (beta, header `managed-agents-2026-04-01`) normally handle this with an `environment_variable` credential: the sandbox holds an opaque placeholder, and the real secret replaces it at egress, when the request leaves. That credential type is not yet supported with self-hosted sandboxes, so it isn't an option for this shop today.

The same behavior is still reachable with a component that the shop operates. The developer runs their own proxy, gives the sandbox a placeholder value in place of the key, and has the proxy replace the placeholder with the real secret at egress.